The founder of a concert-ticket finder is sure why searches drag: the assistant sends Claude the same long instructions on every request. She asks her developer to fix that. He suspects most of the wait comes from the app's own venue-availability lookup instead.

A proposed latency change to a Claude API workload may not reach the place where the time is spent, and a measured number is what shows it. The sound approach is to try her idea first rather than steer her off it.

Prompt caching fits her idea, so he times the current setup and the cached version in the same run, interleaved, on the same tasks, with the cache warm. If the difference falls inside the noise, he reports "can't tell". He also measures how many seconds the lookup takes, and that figure shows whether the time sits somewhere caching can't reach.